The help desk at a university, which deploys Claude Desktop with a third-party provider, got a run of tickets in December 2026. Staff following the internal how-to guide couldn't find a page called System, and the window that they had used to look for plugins no longer matched the screenshots.

The guide was out of date. For third-party deployments, Claude Desktop v18.35363.2 (2026-12-04) changed Settings to the layout used on claude.ai. Pages were regrouped and some were renamed; System, for example, became Desktop app. Plugin browsing moved as well: people open Customize > Plugins > Discover instead of the Directory dialog. The help desk needed to update those two directions in its guide and compare the remaining screenshots with the regrouped pages.